**Q: We ship tool description tweaks several times a week, same tool names. Long-running Claude conversations pick them up mid-stream. What should we do so earlier reasoning survives?**

That depends on whether the `inline-tools-2026-09-15` beta is available to you. On Claude API models with preserved thinking, such as Claude Mythos 5.1 or Sonnet 5.5+, a thinking block is bound to the tools present when it was produced, so swapping in new text under an existing name breaks the check.

With the beta, send the changed definition by value. Without it, the recommendation is to freeze each tool's text for the life of the conversation and replay that text on every request. An ongoing conversation then sees a stale description, but its history stays valid.